A small security firm has built a tool on Claude that helps its clients with defensive work, and its founder wants to know whether there is an official route for offering that tool to customers. Anthropic announced one in the Claude changelog: the Cyber Verification Program (CVP) is accepting constrained product applications, which let organizations apply to offer certain types of cyber products built on Claude. A constrained product is one that customers use for defensive security work without directing the model or seeing its raw output.

Two conditions shape the founder's plan. The CVP accepts these applications for Defense Access, so that is what the firm would apply under. Data retention is also required for these types of products, which means the firm has to accept retention as part of offering the tool.